**Q: The protocol template in the anthropics/healthcare clinical-trial-protocol skill targets ICH-E6, correct?**

Yes. The stated goal of FDA-Clinical-Protocol-Template.md, the template bundled with that Claude Code skill, is to assist investigators in writing a comprehensive clinical trial protocol that meets the ICH-E6 standard. ICH stands for the International Conference on Harmonisation, and ICH-E6 is the template's short name for the *International Conference on Harmonisation (ICH) Guidance for Industry, E6 Good Clinical Practice: Consolidated Guidance*. The template's Resources list also links to the E6 Good Clinical Practice guidance among its FDA documents, so the standard is easy to look up while drafting.